**Opening pages and moving through history with Claude's browser use tool**

Loading a web address, going back, going forward and reloading are all handled by one member of the Claude API's browser use toolset (`browser_toolset_20260801`). Only `http` and `https` pages may load, so the executor (your code that drives the browser) assumes `https://` when the scheme is missing and refuses schemes such as `file:` or `javascript:` with an error result. It acknowledges briefly and attaches a `browser_state` block if the URL or title of the tab is now different. That member is `navigate`, whose `url` also accepts `"back"`, `"forward"` and `"reload"`, alongside an optional `tab_id`.